An auction house catalogs lots with Claude Sonnet 5. Its code requires the model to call a "record lot" function on every request, and appraisers often reopen saved chats about past consignments. After a trial switch to Claude Sonnet 5.6, the cataloging calls come back as errors.

Requiring a tool call is forced tool use, and it returns an error on Claude Sonnet 5.6. The replacement is `auto` combined with strict tools. That fix is one of four steps that a move from Claude Sonnet 5 adds to the shared ones. The saved appraiser chats fall under the second: replay stored conversations through the account that produced them. Third, batch requests stay within 128,000 output tokens. Fourth, any advisor that Claude Sonnet 5.6 rejects is replaced, and the code should expect encrypted advice.